**I'm building a Claude Code plugin and it needs a couple of values from whoever installs it, one of them secret. Can it ask for them, and where does the secret end up?**

It can ask. Claude Code 2.1.83 made plugin options, defined in `manifest.userConfig`, available externally, so a plugin can prompt for its configuration at enable time, when the user turns it on. Mark the secret value like this:

```
sensitive: true
```

Where a sensitive value is stored depends on the platform. On macOS, it goes into the keychain. On other platforms, it goes into a protected credentials file.